A new workspace administrator at a Claude Enterprise design agency, Noor, inherits a pile of add-ons. For each one she wants to know whether it belongs to the company or to an individual, and whether a person or a script put it there.

Two fields on the Plugin object in the Claude Plugins API answer these questions. `owner` is `type: "organization"` when the Plugin lives in a plugin marketplace the organization owns, or `type: "user"` with a `user_id` when it lives in that member's personal plugin marketplace. `created_by` records who created it: a user actor, or an `api_actor` carrying the Admin API key's `api_key_id`, in the same form the Compliance API activity feed uses. It is null when no creator is recorded. The Plugins API is available to Claude Enterprise organizations only, not Claude Console organizations or those with HIPAA readiness enabled.